Consider a file-search tool handed to the streaming tool runner (beta) of the Claude API Go SDK, where the developer wants `EagerInputStreaming` set on it. Two changes are involved. The handler gains its own input checks, because the runner does not validate input against the tool's schema. The request's `params.Tools` also gains an entry that has the `EagerInputStreaming` field and reuses the tool's `Name()`, `Description()` and `InputSchema()`. The type of that extra entry is `BetaToolParam`.

```go
// tools contains the file-search tool; params.Tools contains its BetaToolParam
runner := client.Beta.Messages.NewToolRunnerStreaming(
    tools,
    anthropic.BetaToolRunnerParams{BetaMessageNewParams: params, MaxIterations: 5},
)
```